The CONVERSATIONAL category in the Brand Voice plugin's discover-brand source ranking holds implicit brand voice taken from actual communications. Tribe AI's reference lists sales call transcripts (especially from successful calls), meeting notes with customer-facing language, internal discussions about positioning, and Slack threads discussing brand decisions as its signals. The category's trust weight is 0.6, reflecting that these materials are valuable for spotting patterns but are not prescriptive about how the brand should sound.